An MCP server's schema, forwarded to the Claude API as a tool with `strict: true`, may contain keys that JSON Schema never defined. So may a schema built with ArkType's `.configure()`, Zod's `.meta()`, or Pydantic's `json_schema_extra`. Structured outputs reject most of these nonstandard keywords with a 400 error that identifies the keyword by name. A custom `x-order` triggers it, and so does OpenAPI's `nullable`:

```json
{ "type": "integer", "nullable": true }
```

On Claude 5.5 and earlier models, some rules are different.